December 17, 2026 is the date Anthropic set for its proactive agent to switch on in Team plans, one week after the December 10, 2026 announcement that named that date. A Team owner who wants it earlier can enable it before then, and one who does not want it can leave it disabled. The agent in question is Claude Duet, which checks connected tools such as email and calendar.